Arjun, an Owner at a publishing house, has a list of 20 document tags that Claude should leave alone. One was created this morning and doesn't show up. A sister imprint's Claude organization, connected to the same Microsoft Entra tenant, already blocks 35 different tags.

In sensitivity label blocking, a beta feature for Claude Enterprise plans, he opens "Blocked sensitivity labels," clicks "Add labels," searches for and selects each Microsoft Purview label, and clicks the button that adds them. To stop blocking a label, he removes it on the same page.

A new label can take time to appear, and signing in to Microsoft again refreshes the list. The limit is 48 labels per tenant, counted across every Claude organization connected to it. With 35 in use, 13 remain, so the two organizations need to agree on priorities.